Two screens in a survey-analysis product need Claude message batch IDs. A sidebar shows a short list and should load quickly, while a monthly export must include every batch. The PHP developer has started tracking page positions manually.

List methods in the Claude API are paginated, meaning results arrive a page at a time. The Anthropic PHP SDK attaches auto-paginating iterators to each list response, so no manual page requests are needed.

```php
$client = new Client();

$page = $client->beta->messages->batches->list(limit: 20);

// Sidebar: current page only
foreach ($page->getItems() as $item) {
    echo $item->id, PHP_EOL;
}

// Export: current page and all later pages
foreach ($page->pagingEachItem() as $item) {
    echo $item->id, PHP_EOL;
}
```

`getItems()` stops at the end of the page already fetched, which suits the sidebar. `pagingEachItem()` starts with the current page and continues through the rest, making additional network requests as it goes. Because it includes the current page, running both loops as written prints those IDs twice.